A product designer has used Claude for a long while on a personal account registered to his work email. His employer has just added him to its Claude Enterprise organization, and he wants to know whether the old account has to go.

On Claude Team and Enterprise plans, someone in this position has two options. He can hold on to both the personal account and the organization account, switching between them by clicking his initials or name in the lower left corner. Or he can close the personal account. One exception applies: keeping both isn't possible if the organization has claimed his account.

Before closing anything, he should know that not everything moves from a personal account to the organization. The Help Center article "Move your personal Claude account to a Team or Enterprise organization" covers that move.